**Q: Claude Code says my organization's policy blocked my request. I'm new here and don't know how to get the conversation moving again. What are my options?**

There are two, and Claude Code 2.1.325 (November 13, 2026) added a line under that error listing them. You can run `/rewind` and change the message, or you can run `/clear`. If you want to reword what you asked, `/rewind` followed by an edited message is the route for that. On 2.1.325 or later, look just below the policy error and you should see this guidance; `claude --version` tells you which version is installed.